**Q: I just installed the Telegram plugin for Claude Code and have a bot token sitting in my clipboard. Is there something built in that helps me hook it up?**

Yes. The Telegram plugin in Anthropic's claude-plugins-official GitHub repository ships with a skill named `configure`, which you invoke yourself as `/telegram:configure`. It sets up the Telegram channel in two parts: it saves your bot token, and it reviews the access policy that decides who can reach you through the bot.

The skill's description lists when it should be used: when you paste a Telegram bot token, ask to configure Telegram, ask "how do I set this up" or "who can reach me," or want to check the channel's status. With a token in hand, you would run:

```
/telegram:configure 123456789:AAHfiqksKZ8...
```